**A conversation between two engineers about withheld instructions**

Dana and Luis were comparing output from the Compliance API's user preferences endpoint, a beta feature for Claude Enterprise organizations that returns members' `conversation_preferences` (claude.ai) and `cowork_global_instructions` (Cowork).

**Luis:** Marta showed me the instructions she saved this morning, yet she isn't in the default response.

**Dana:** Then her values may be withheld. Did she ever move her personal account's data into an organization?

**Luis:** At a previous employer, in August 2026. She abandoned it halfway, and nobody had claimed the domain.

**Dana:** That qualifies. Any move started before September 1, 2026 (UTC) counts, finished or not, with or without a domain claim. The destination can be an organization outside our parent.

**Luis:** What else triggers it?

**Dana:** A domain claim, where people are asked to move their personal data in or to start fresh without it. Choosing the fresh start withholds both values, and so does missing the deadline to answer. The claim can involve an outside organization too.

**Luis:** Her text is new, though. Surely that comes through.

**Dana:** It doesn't. The endpoint handles her as a member with no instructions, even after she saves new ones.

**Luis:** And if I add `include_unset=true`?

**Dana:** She appears, with `null` in both fields.

**Luis:** How do I tell her apart from someone who never typed anything?

**Dana:** From the response, you can't. No field flags a value as withheld. Relabel your "no instructions" column as "none returned", because neither a missing row nor a `null` proves that a member has nothing saved.